**Ten cents per million tokens: whose price is it?**

A rate of $0.10 USD per million tokens for reading from the prompt cache is not a platform-wide figure, since each model has its own cache read price. It took effect on October 7, 2026, replacing $0.20 USD, and equals 0.05x the base input price where the earlier rate was 0.1x. Only reads became cheaper; cache writes and all other prices stayed where they were. The model that received this cut was Claude Sonnet 5.5.